**Config design question: should the Voyage AI hostname be a constant, or stored alongside each API key?**

Store it alongside the key if any of your keys might be scoped to a geography. For Voyage AI embeddings through MongoDB Atlas, the host follows from how the model API key is scoped. An ordinary Atlas model API key works with `ai.mongodb.com`, so its embeddings URL is `https://ai.mongodb.com/v1/embeddings`. The exception is a key scoped to a geography, which uses the endpoint belonging to that geography.

A constant is fine when none of your Atlas keys has a geographic scope. Keys issued by the Voyage AI platform rather than Atlas are a separate case, which MongoDB covers in its guide "Migrate your applications to use the Atlas Embedding and Reranking API".